**Four calls between a GitHub repository and a review**

Claude Managed Agents, reached in the Python SDK through `client.beta`, separates the reviewer from the thing being reviewed. The agent, a persistent and versioned object, describes who does the work. The session is one run of that agent inside an existing environment.

The first call, `client.beta.agents.create`, receives `name`, `model="claude-opus-5-6"`, `system` and `tools`. It belongs in setup rather than the request path, and its ID is stored for reuse. Nothing in it names a repository.

The second call supplies what is specific to this run:

```python
import os

session = client.beta.sessions.create(
    agent={"type": "agent", "id": agent.id, "version": agent.version},
    environment_id=environment.id,
    async_tools={"type": "enabled"},
    title="Code review session",
    resources=[
        {
            "type": "github_repository",
            "url": "https://github.com/owner/repo",
            "mount_path": "/workspace/repo",
            "authorization_token": os.environ["GITHUB_TOKEN"],
            "checkout": {"type": "branch", "name": "main"},
        }
    ],
)
```

Each field of the resource answers one question. Which repository? `url`. Where is it mounted? `mount_path`. Which branch? `checkout`. With what credential? `authorization_token`, read here from the `GITHUB_TOKEN` environment variable.

Calls three and four open the event stream and send the instruction, in that order:

```python
with client.beta.sessions.events.stream(session_id=session.id) as stream:
    client.beta.sessions.events.send(
        session_id=session.id,
        events=[
            {
                "type": "user.message",
                "content": [{"type": "text", "text": "Review the auth module"}],
            }
        ],
    )
    for event in stream:
        ...  # process events
```

The instruction travels as one item in the `events` list, and its `content` is itself a list of blocks, here a single `text` block. The order is called stream-first. A stream carries only events that occur after it opens, so anything the session emits between an early send and a late open never arrives on that stream.